Baking federation parameters into a container image, or moving between environments with no code change, calls for file-based configuration on Claude Platform. The same file can serve the `ant` CLI and the Claude SDK, which both read it. Claude Code and the Claude Agent SDK pick it up without additional steps, since they honor the identical active-profile resolution order. This named configuration file is a Workload Identity Federation profile.